The `/add-commerce-flow` command in the commerce-builder Claude Code plugin recognizes ten flow names from the anthropics/commerce-agents reference. Five are shopping flows: `search-discovery`, `planning-goals`, `purchase-research`, `memory-personalization` and `customer-care`. The other five are merchant flows: `performance-insights`, `catalog-listings`, `inventory-operations`, `pricing-promotions` and `marketing-campaigns`. Each shopping flow goes into a shopping agent and each merchant flow into a merchant agent. If the argument is not a recognized flow name, the command tells Claude to list all ten with one line each, shopping and merchant separately, and ask.